**Finding an organization's current members through the Compliance API**

To find out which users are currently members of a given organization, a caller of the Claude API's Compliance API sends a GET request to a path that names that organization. The `org_uuid` path parameter carries the organization's identity, and the path ends in `/users`:

```
GET /v1/compliance/organizations/{org_uuid}/users
```

What comes back is a listing of current user members for the organization that `org_uuid` identifies. The name of this endpoint is "List organization users".